`data/ca.crt` and `data/ca.key` are the certificate and private key of the self-signed CA generated for a manual deployment of the Anthropic Helm chart for MCP tunnels (version 2.1.0, research preview on Claude Platform). The certificate, `data/ca.crt`, gets registered in the Claude Console. The key, `data/ca.key`, stays with the operator in durable, secure storage, because it is needed to sign a fresh server certificate at renewal time.